**Pre-upload checklist for a Claude custom skill?**

There are four checks to make on the skill's files before the ZIP goes up to Claude:

1. Read through `SKILL.md`, the skill's instruction file, and make sure it is clear.
2. Confirm that the `description` in the frontmatter accurately says when Claude should use the skill, since Claude reads that field to decide whether to load it.
3. Verify that every file the skill refers to really exists.
4. Validate the frontmatter, for example with `skills-ref validate ./my-skill`, which checks it against the Agent Skills specification, or with `claude plugin validate ./my-plugin` if the skill is part of a plugin.